**Q: `/status` in Claude Code lists a skill from our marketplace as ignored, even though the GitHub repo is in our allowlist. We have `allowManagedPermissionRulesOnly` on. What should I look at?**

Check that the marketplace's entry meets the conditions for its type. For a `github` entry in `strictKnownMarketplaces`, the managed allowlist of marketplace sources, compare the entry's optional `path` field with the path the marketplace was added with. The two must match, or both must omit it. For a marketplace that was added with the path `plugins`, the entry should carry the same value:

```json
{ "source": "github", "repo": "your-org/your-marketplace", "path": "plugins" }
```

If the marketplace was added without a path, leave `path` out of the entry too.